A contractor works across three client repositories. She has decided to try a set of engineering skills for her AI agent and wonders what must happen first, and whether she has to repeat it every morning.

For the Matt Pocock's Skills plugin in the Claude marketplace, the listing's usage instructions begin with one command:

```
/setup-matt-pocock-skills
```

It is run once per repo, and it configures two things: issue tracking and documentation paths. Because the unit is the repo, the contractor would run it three times in total if she wants the skills in all three projects, once in each. She does not need to repeat it daily.

After setup, the listing says to use the working skills, such as `/grill-me` to stress-test a decision, `/to-tickets` to break plans into trackable tickets and `/implement` to build from specs with TDD (test-driven development).